**Tidy contact details, untidy tagline lengths**

A trade-show app builds an exhibitor directory from whatever blurbs companies send in. Each entry needs an email address, a website and a setup date in consistent forms, plus a tagline short enough for a 60-character slot on the badge.

Structured outputs in the Claude API, which hold Claude's response to a JSON schema, cover the first need. A string field can use the formats `date`, `time`, `date-time`, `duration`, `email`, `hostname`, `uri`, `uuid`, `ipv4` and `ipv6`.

```json
{
  "type": "object",
  "properties": {
    "contact": {"type": "string", "format": "email"},
    "website": {"type": "string", "format": "uri"},
    "setup_day": {"type": "string", "format": "date"},
    "tagline": {"type": "string"}
  },
  "required": ["contact", "website", "setup_day", "tagline"],
  "additionalProperties": false
}
```

The badge limit has to live elsewhere, since the string constraints `minLength` and `maxLength` are not supported. The app measures the tagline in its own code after the response is parsed.